**Worked example: a host who cannot start a meeting in an Electron app**

Suppose a developer is embedding Zoom meetings in an Electron app with the Meeting SDK, and the host's start flow is failing. She opens the Meeting SDK Electron preflight runbook from the partner-built Zoom plugin in Anthropic's knowledge-work-plugins repository.

She begins by comparing her code with the lifecycle that the runbook prescribes. Initializing the SDK and registering event handlers comes first, and authenticating the SDK session or token comes second. Joining or starting the meeting or webinar with role-appropriate credentials is third, and handling in-meeting events and network/media state updates is fourth. Her code follows that sequence.

Her log shows a 401. The runbook's fast decision tree associates 401 and signature errors with backend signature claims, time skew, or an app credentials mismatch. Two items on its credentials list are relevant: the Meeting SDK app credentials (Client ID/Secret) and the Meeting SDK signature/JWT, which the backend generates. In this example she finds mismatched app credentials and corrects them.

On the next run the 401 is gone and the UI loads, but the host still does not get into the meeting. A different branch of the tree covers a UI that loads but cannot join: a wrong role, ZAK or password field, or invalid meeting data. She returns to the credentials list, whose remaining entries are the meeting identifiers (`meetingNumber` and password) and a ZAK for host start flows when needed. The meeting number and password are correct. Her host start flow needs a ZAK, and the app was not supplying one, so she adds it.